A firewall log at a boat-rental company shows calls to a weather service, and the developer can't match that host to anything her booking agent's server is supposed to contact. She then remembers the extra component that a colleague set up to hold the weather service's key.

That component is the egress gateway, an optional part of self-hosted Claude Managed Agents. When you run it, the gateway connects to the hosts that you list for it and sends them the credential values that you store for them. Its connections sit outside the server's own list of destinations, which covers only the server.

To explain the log entry, she checks the gateway's host list, not the server's destinations. Each host on that list is worth reviewing, since it receives the credential values stored for it.